Prices and lead times are measured in different units, and scoring suppliers in the StockPilot workshop puts both on a common [0,1] scale first. The method is min-max normalization over the set of candidates, arranged so that 0 marks the best price or lead time. Reliability runs the other way, with higher meaning better, and it arrives on [0,1] without rescaling. This step precedes scoring in Anthropic's `supplier-selection` skill.